`query()` is the primary function of the TypeScript Agent SDK for interacting with Claude Code. It creates an async generator that streams messages as they arrive. The function takes one object with a required `prompt`, which is a string or an `AsyncIterable<SDKUserMessage>`, and an optional `options` configuration object, and it returns a `Query`.

```typescript
function query({
  prompt,
  options
}: {
  prompt: string | AsyncIterable<SDKUserMessage>;
  options?: Options;
}): Query;
```